Having watched dial-up give way to broadband, on-prem systems move to virtualization and then cloud, and AI arrive inside AWS and Facebook, one nonprofit technology leader said he "didn't need any convincing to implement AI." His path ran from America Online in the late nineties and early 2000s to Amazon Web Services, and then to Facebook, where he built out the AI network. That leader is William Bondurant, now CTO of RAINN, the Rape, Abuse & Incest National Network.